Since December 17, 2026, Claude Desktop versions from 4.16336.0 on have ignored one managed setting, and v19.56994.1 removed it on 2026-12-22 as a breaking change. Administrators were told to use `desktopHome` in its place. A managed configuration needs this update if it still contains the removed key, which is named `chatAdvancedFileAnalysisEnabled`.